**Q: A coworker mentioned `wait_20261101` in a code review and I'd never heard of it. What is it tied to, and does it work on any Claude model?**

It's tied to async tools in the Claude API. Async tools cover the case of a slow tool: your application responds to the tool call immediately and delivers the actual result afterward.

Support depends on the model. Look up `async_tools.supported` in the model's `capabilities` object from the Models API. If it is `false`, the API answers with a 400 error whenever the request contains either of these:

- the `wait_20261101` tool
- a `tool_result` block with `status: "running"`

Check the flag for the model in your coworker's change before merging. A value of `true` still leaves room for rejection on other grounds, such as a call that can't be async.